The Site Reliability Agent recipe, in the `claude_agent_sdk` folder of the Claude Cookbooks, gives its agent a tool server built on the Model Context Protocol (MCP). The server runs as a JSON-RPC subprocess and offers 12+ tools for metrics, infrastructure, diagnostics and documentation. For monitoring, the recipe integrates Prometheus and issues PromQL queries covering error rates, latency and DB connections. PagerDuty and Confluence integrations are optional production extensions, added through conditional MCP tool registration.